**`/effort` and `ultrathink` on Bedrock, Google Cloud and the Claude apps gateway**

`/effort` and `ultrathink` were improved in Claude Code 2.1.347 (December 14, 2026) for sessions on Bedrock, Google Cloud and the Claude apps gateway. The improvements applied to newer models. With them, changing the effort level keeps the prompt cache, and a turn that uses `ultrathink` runs at the xhigh effort level.